Roughly five minutes is enough for a prospective facilitator to get oriented. In that time an educator can learn what the trainer kit includes and how to run their own session with it, why educators should be central to AI decisions, and how the kit relates to the course AI Fluency for pK-12 Educators. That orientation is the introductory lesson of Claude Academy's AI Fluency for pK-12 Train the Trainer course.